**Worked example: placing a team on Anthropic's three stages of AI at work**

Anthropic's guide "Deploying Claude across your organization" describes three stages. Claude in 2023 stands for "Collaborate with Claude," meaning asking questions and getting answers. Claude Code in 2025 stands for "Build with Claude," meaning faster development cycles and shipping faster. Claude Cowork in 2026 stands for "Delegate to Claude." A manager can use these labels to describe how people in a company work today. Consider three employees.

**An analyst** asks Claude how to approach a financial model, reads the reply and builds the model alone. This is the 2023 pattern of collaboration.

**A developer** gives Claude Code a long task at the command line. This matches the 2025 stage, building.

**A lawyer** has Claude Cowork draft a contract against the legal team's own template and receives the completed draft. This is delegation, the 2026 stage.

The lawyer's case fits what the guide says about results. In Anthropic's view, the employees who see real results embed AI into how work actually gets done. Such AI reads the analysts' own spreadsheets, drafts against the templates that legal already uses, and updates the CRM where the sales reps work. It returns finished work rather than suggestions.

The analyst is also among the people whom the third stage is meant for. The guide says that in 2026 Claude Cowork brings Claude Code's agent capability to the desktop for non-developers, naming analysts, lawyers, account executives, product managers and marketers among others.